**Anthropic managed versus Agent Platform**

Claude Models on Google Cloud (Anthropic managed) is not the same offering as Claude on Google Cloud's Agent Platform. Anthropic runs the first one, which is the Claude API reached through a Google Cloud project. Google manages the second, which was formerly called Vertex AI. Each has its own Claude Code setup, so someone who uses Agent Platform should follow the instructions for Claude Code on Google Cloud's Agent Platform instead of the Anthropic-managed instructions.